**List Session Threads on Google Cloud (Anthropic managed)**

List Session Threads is the beta Managed Agents endpoint that returns one session's threads. On Google Cloud (Anthropic managed), its URL sits on `claude.googleapis.com` and includes the project, the `global` location and the workspace ID ahead of `/invoke/v1/sessions/$SESSION_ID/threads`. Authentication uses a bearer token printed by `gcloud`.

```bash
curl https://claude.googleapis.com/v1/projects/$ANTHROPIC_GOOGLE_CLOUD_PROJECT/locations/global/workspaces/$ANTHROPIC_GOOGLE_CLOUD_WORKSPACE_ID/invoke/v1/sessions/$SESSION_ID/threads \
    -H 'anthropic-version: 2026-10-21' \
    -H 'anthropic-beta: managed-agents-2026-04-01' \
    -H "Authorization: Bearer $(gcloud auth application-default print-access-token)"
```